**How to prepare a key and a client before uploading plugins**

Two settings determine whether a job can recover when Create a plugin or Create a version fails in the Claude Platform Plugins API. They matter because the API has no `Idempotency-Key` support on any endpoint. Resending without a check can store the same files as two versions, and you cannot delete one version afterward.

**Step 1: give the key a read scope as well as `write:plugins`.** Some outcomes leave you unsure whether the files were stored, and the checks that settle it are reads. The uncertain outcomes are a lost response and any `5xx` other than `503` with `error_code: "registration_pending"`, which does mean stored. A `404` almost never means stored. If the IDs that you sent and the other causes of a `404` do not account for it, handle it as a `5xx` and check.

**Step 2: send one request per call.** By default, the SDK can send an upload as many as three times and shows your code only the final response. Set the retry option to `0` on the client that uploads:

| SDK language | Option |
| --- | --- |
| TypeScript, PHP | `maxRetries` |
| Java | `.maxRetries()` |
| C# | `MaxRetries` |
| Go | `option.WithMaxRetries()` |
| Other SDK languages | `max_retries` |

**Step 3: plan for cases where retries stay on.** The `ant` CLI also retries and offers no switch to stop it. If its last response is a `429`, or a `409` that has no `error_code`, find out whether an earlier attempt was stored before you upload again.